**Error forwarding in gateways for Claude Desktop on 3P**

Error forwarding is the requirement that an LLM gateway for Claude Desktop on 3P (third-party) passes on the provider's status code and error body unchanged when the provider rejects a request. It affects recovery from too-long errors and from rejected thinking blocks. Where the provider's too-long error is the trigger for compaction, the session compacts the conversation and retries only if that error reaches it unchanged.